Developers porting an OpenAI Agents SDK `@input_guardrail` to the Claude Agent SDK (Python) may want a registered check that stops a prompt before Claude sees it. The hook with that structure is `UserPromptSubmit`. Plan for what the caller gets after a block. As of March 9, 2026, the reason supplied by the hook was not surfaced, and reading `ResultMessage.result` gave an empty string in place of the rejection text.